Priya maintains a build agent written with the Python Agent SDK, and she wants the shell commands it runs to follow a fixed set of network rules. Those rules belong in `SandboxNetworkConfig`, the network-specific configuration passed under the `network` key of `SandboxSettings`, which itself goes in the `sandbox` option:

```python
from claude_agent_sdk import ClaudeAgentOptions

options = ClaudeAgentOptions(
    sandbox={
        "enabled": True,
        "network": {"allowedDomains": ["pypi.org"]},
    }
)
```

Two limits matter for her design. The network settings apply to sandboxed Bash commands when `enabled` is `True` in the parent `SandboxSettings`, and `enabled` defaults to `False`, so she has to turn it on. They also do not restrict the WebFetch tool. If her agent reads web pages through WebFetch, she controls that traffic separately with permission rules.